A finished package sitting one click away from an email has already eroded the control on any restricted geometry inside it, even if nobody has pressed send. A check placed at the sending step would therefore come too late, so the block belongs at the moment files are gathered. That is the reasoning the `supplier-quote-request` skill in the Claude for Manufacturing plugin gives for having Claude halt on restricted technical data ahead of assembly.